**Q: I assumed every MCP server I manage for Claude Desktop would also appear in the Excel add-in. Only some do. What decides it?**

Claude for Microsoft 365 uses a server from "Managed MCP servers", on the Enterprise Admin Console's Connectors page under Desktop 3P, only when all five of these settings match:

- "Transport" is "Streamable HTTP", or "SSE (legacy)" if the server also accepts Streamable HTTP.
- "URL" and "Headers" contain no placeholder in double braces, such as `{{name}}`.
- "Tool policy" has no rules.
- "Headers helper script" is empty.
- "OAuth" is "None" or "Auto-register (dynamic client registration)".

A single mismatch keeps the server out of the add-in, and neither the add-in nor the console tells you why, so compare each missing server against this list.